A theater company opens a Claude project for every production and wants a script to clear them out after closing night. The stage manager has one worry: people sometimes keep chatting about a show for weeks while they pack up sets and settle invoices.

As of December 11, 2026, the Compliance API could delete projects in the new projects experience, as well as their files, so the cleanup can be scripted. The stage manager's worry is justified, though. Deleting such a project also deleted its remote sessions, which could affect chats that continue in those sessions.

Order matters in the script. It exports whatever the company must keep, such as cue lists and budget notes, before any deletion. The developer also adds a confirmation from the production team that no one is still working in the project's sessions, and only then deletes.